**"Sign-in is blocked by this device's configuration"**

"Sign-in is blocked by this device's configuration" is a Claude Desktop message that points to a policy problem on a managed computer, including one set up for Cowork (local mode) under the HIPAA configuration on a Claude Enterprise plan. It means Claude Desktop can't read the `forceLoginOrgUUID` value, which names an organization, in the Claude Desktop policy. The administrator fixes it in three steps: correct the value, deploy the policy again, and restart Claude Desktop.